**Should my browser driver's `left_click` return a success message so Claude knows the click happened?**

There's nothing to return. With the browser toolset, which is in beta in Anthropic's Python and TypeScript SDKs, `left_click` is typed `None` in Python and `Promise<void>` in TypeScript, and the result text Claude reads is "Clicked." Your method only performs the click, using the `target` and `tab_id` fields of the `BetaBrowserLeftClickInput` it receives.

```python
def left_click(
    self, context: BetaToolsetCallContext, input: BetaBrowserLeftClickInput
) -> None:
    self.backend.click(input.target, input.tab_id)
```

The TypeScript body is `await this.backend.click(input.target, input.tab_id);`. In each case `backend` is your own wrapper around a browser automation library such as Playwright.